**What keeps Claude Code from acting without you**

A teammate asking "is this safe?" usually wants to know who decides when an AI agent changes code or runs something. With Claude Code the user decides: approval is the gate for editing a file, executing a shell command or making an external call, and the chosen permission mode sets how much passes without a prompt. Teams can optionally add sandboxing at the operating-system level for shell commands. This approval-based architecture is what is meant when Claude Code is called permission-first by design.